Four files sit in a `data` folder after an afternoon of OpenSSL work: `ca.crt`, `ca.key`, `tls.crt` and `tls.key`. The developer, who is connecting Claude to a print shop's private job queue, knows one of them must go to the Claude Console, where a badge beside her connection's name says a certificate is missing.

She is setting up MCP tunnels on Claude Platform, a research preview feature with access by request. The tunnel's proxy container terminates inner TLS with a server certificate, `data/tls.crt`, signed by a certificate authority (CA) that she controls. The file the Console asks for is that CA's certificate, `data/ca.crt`.

On the tunnel detail page she clicks **Add certificate** and either uploads `data/ca.crt` or pastes its contents. The **Needs certificate** badge next to the tunnel's name then goes away.